**Unrecognized `models[]` values: legacy error versus empty match**

`models[]`, the model-name filter, treats unknown names differently depending on the endpoint. On the legacy Claude Enterprise usage and cost reports, a name the API does not recognize produces a 400 error. On `/analytics/usage` and `/analytics/cost`, the endpoints of the beta Usage and Cost Analytics API, that name just matches nothing, and no error points out the bad value.